The Q2 FY2023 extraction in the sample output of the Claude Cookbook recipe "Using Haiku as a sub-agent" (published March 13, 2024) is unfinished. Written by a Claude Haiku 5.5 sub-agent, it breaks off in the first item of its Geographic Segment Performance list, immediately ahead of the XML tag that closes the quarter's block:

```
- **Americas:** Declined 7.6% in Q2 ($37.8B vs. $40.</info>
```

The cut-off line demonstrates that an extraction returned by a sub-agent is not always complete.